An empty `thinking` block from Claude Mythos 5.2 gets the same treatment as a full one: it is passed back to the API unchanged on every turn. These blocks also depend on the account that generated them. If a request contains Claude Mythos 5.2 thinking blocks produced by another account, the API drops them. Replay a stored conversation through its original account, or through an account linked to that one.